**Device-code sign-in opens the identity provider's page, not ours**

*Claude Desktop, bootstrap server, device-code mode. The browser lands on our IdP's device page instead of the page we host. What's the rule here?*

In device-code mode, `verification_uri` must have the same origin as `bootstrapUrl`, the address of your bootstrap server. Claude Desktop uses this mode for the bootstrap sign-in when `bootstrapOidc` is unset, and the device code flow runs on the server's own origin.

Landing on the identity provider's device page is the symptom of breaking that rule. The fix is to federate behind your own page: point `verification_uri` at a page on the `bootstrapUrl` origin, and have that page federate to your identity provider.